**`max_wait_seconds`**

`max_wait_seconds` is an optional field of the wait tool, the Claude API tool that Claude calls to wait for the result of an async tool call. It states the longest that one wait can last. The value is an integer number of seconds, from `1` to `86400`. The API tells Claude the value but doesn't enforce it, so the application applies the limit.

```json
{ "type": "wait_20261101", "name": "wait", "max_wait_seconds": 600 }
```